# Worked example: reading a `BetaRBACGroup` response

An administrator of a Claude Enterprise organization, the only kind of organization with access to the RBAC Groups API, has called `POST /v1/organizations/rbac_groups` on the Claude API with the name `Engineering`. RBAC stands for role-based access control. The endpoint is one of the beta organization endpoints, and its return value is a `BetaRBACGroup` object. The example HTTP 200 response is:

```json
{
  "id": "rbac_group_012rppKaSVsmTo6NqRDXQXNF",
  "created_at": "2024-10-30T23:58:27.427722Z",
  "name": "Engineering",
  "role_ids": [
    "rbac_role_016J8xVtKpDq3Wy9ZmN2hR4s"
  ],
  "source_type": "direct",
  "type": "rbac_group",
  "updated_at": "2024-10-30T23:58:27.427722Z"
}
```

**What kind of object is it?** The `type` field answers with `"rbac_group"`.

**Which group is it?** The `id` field identifies it, and in this example the value opens with the prefix `rbac_group_`. The `name` field repeats the name that the administrator sent.

**What is in `role_ids`?** It is an array of role IDs. The single entry here opens with `rbac_role_`, a different prefix from the group's own ID.

**Why does `source_type` say `"direct"`?** Groups created via the API get that source type, so any group made with this endpoint shows it.

**When was it made?** The `created_at` and `updated_at` fields hold timestamps, and both read `2024-10-30T23:58:27.427722Z` in this response.

Those seven fields, `id`, `created_at`, `name`, `role_ids`, `source_type`, `type` and `updated_at`, make up the whole example response.